**Sorting Fable and Mythos models by access conditions**

Access conditions split these models into three groups on Claude Models on Google Cloud (Google managed):

- **No limited-availability label:** Claude Fable 5 (`claude-fable-5`), Claude Fable 5.1 (`claude-fable-5-1`) and Claude Fable 5.2 (`claude-fable-5-2`).
- **Limited availability:** Claude Mythos 5 (`claude-mythos-5`), Claude Mythos 5.1 (`claude-mythos-5-1`) and Claude Mythos 5.2 (`claude-mythos-5-2`).
- **Invited customers:** the research preview called Claude Mythos Preview, described further under Project Glasswing (anthropic.com/glasswing).